Dana builds the patient intake page for a clinic. Front-desk staff will guide patients through it over a shared view, and she wants the medical record fields blocked out entirely, with nothing showing.

Full masking is the pattern for this in the Form Completion Assistant use case of the partner-built Zoom plugin in Anthropic's knowledge-work-plugins repository. Of its three privacy patterns for the Zoom Cobrowse SDK, this is the recommended one. All sensitive fields are completely hidden from the support agent, and it is meant for SSNs, passwords, credit cards and medical records.

```javascript
const settings = {
  piiMask: {
    maskType: "custom_input",
    maskCssSelectors: ".pii-mask, .sensitive, [data-private]"
  }
};
```

The selector list gives Dana three ways to mark a field: the `pii-mask` class, the `sensitive` class, or a `data-private` attribute. A field matching any one of them is hidden.